A launch checklist for an escape room chain's booking agents has a single line for security: "operator's tests passed." The developer wonders what that line proves.

For workload authorization grants, the JWTs that a self-hosted Claude Managed Agents deployment signs and trades for access tokens, it proves two checks only. The operator's tests try the authorization server's `agent_id` check, expecting `invalid_grant`, and its `scope` check, expecting `invalid_scope`. The untested checks have to be confirmed in the configuration.

The developer adds these lines:

- A self-signed grant fails on its signature.
- A self-signed client assertion fails on its signature.
- The MCP server (the tool server that agents call) answers `401` to a working token with two letters near its end swapped.
- The MCP server answers `401` to a valid token issued for another audience.